For Claude Enterprise, the Agent SDK monthly credit varies with the kind of plan. Usage-based Enterprise plans carry a $20 credit. On seat-based Enterprise plans, Premium seats carry $200, while members on Standard seats aren't eligible to claim the credit at all. The credit is available starting June 15, 2026, applies only to Claude Agent SDK usage, and refreshes with the billing cycle.